# Worked example: tailoring the Claude Code terminal

Priya keeps several Claude Code terminal tabs open and wants each one to be easier to read and use. She needs version 2.1.47 (February 18, 2026) or later to have all four features below.

**Her own spinner tips.** Spinner tips are the hints Claude Code shows with its spinner. Release 2.1.45 (February 17, 2026) added the `spinnerTipsOverride` setting to customize them. Priya supplies an array of strings under `tips`:

```json
{
  "spinnerTipsOverride": {
    "tips": ["Run the tests before pushing", "Keep commits small"],
    "excludeDefault": true
  }
}
```

The `excludeDefault` key is optional. She sets it to `true` because she wants to see only her two tips and none of the built-in ones.

**Tabs she can tell apart.** She types `/rename` with nothing after it. Since 2.1.41 (February 13, 2026), calling the command without arguments made Claude Code generate a session name from the conversation context. Version 2.1.47 went further and had `/rename` update the terminal tab title by default, so one command labels both the session and the tab.

**Multi-line prompts.** Her prompts often span several lines. In 2.1.47 a keybinding action named `chat:newline` appeared for configurable multi-line input, and that is the action she binds to her preferred key.

**Extra directories in the statusline.** She brings a shared library into the session with `/add-dir`. The statusline JSON, the data that external scripts can read, gained `added_dirs` in its `workspace` section in 2.1.47. Her script reads that field to learn which directories `/add-dir` added.